**Why is a 429 retried on create calls when a 503 isn't?**

*Both look temporary to me. I noticed the difference with `client.Beta.Agents.New()` in the Anthropic Go SDK.*

The dividing line is whether the API could have processed your request. For some create methods, `client.Beta.Agents.New()` among them, the SDK retries in just two cases: the API answered 429 Too Many Requests, or the SDK couldn't connect and so never sent anything. In either case the request went unprocessed, and trying again can't produce a second resource.

A server error such as a 503 gives no such assurance, because the resource might already have been created. The SDK returns that error without retrying to avoid duplicates. Most other methods, like `client.Messages.New()`, do retry 5xx errors.